**Lockout checks when replacing an enforced IP allowlist**

An enforced IP allowlist must keep at least one range, and it must cover the address that sends the replace request. The check stops there: other systems in the organization are not considered, and a successful replace can cut them off. On the Claude API's Replace IP Allowlist endpoint (beta, `POST /v1/organizations/ip_allowlist`), dropping the caller's own address returns 400 with `ip_allowlist_would_lock_out`. Emptying the list returns 400 with `ip_allowlist_cannot_remove_last_range`, which is avoided by including a range or by first turning enforcement off.